**Q: I've got a Zoom Cobrowse session running and want to wire my UI to state changes. What event names does the SDK have?**

Nine session events appear in the zoom-cobrowse-sdk skill, the Zoom Cobrowse SDK reference inside the partner-built Zoom plugin for Claude:

- `pincode_updated`
- `session_started`
- `session_ended`
- `agent_joined`
- `agent_left`
- `session_error`
- `session_reconnecting`
- `remote_assist_started`
- `remote_assist_stopped`

The last two names refer to remote assist, the feature that lets an agent scroll the customer's page. The skill's Session Events Reference, `references/session-events.md`, covers all event types, while `examples/session-events.md` is its example of handling session lifecycle events. For debugging connection issues, the skill directs readers to the `session_error` entry in that example.